Three mornings in a row, an on-call engineer finds `REVIEW-RUN-EXIT: 99` in the log of the team's automated code review and can't tell whether something crashed.

Nothing failed on those invocations; they were skipped. The Claude Cookbook's cron entry for `scheduled_review.py`, the scheduled reviewer built on the Claude Agent SDK for Python, wraps the script in a lock:

```bash
flock -n -E 99 .review.lock .venv/bin/python scheduled_review.py /path/to/your/repo
```

`flock -n` skips an invocation while the previous one still holds the lock, and `-E 99` gives that skip its own exit code so it is never mistaken for a failure. One skip is normal overlap. Repeated skips like these mean that runs are outlasting the schedule.

On Linux hosts `flock` comes from util-linux. A teammate copying the entry to a Mac needs an extra step, since macOS has no `flock` by default; Homebrew's `flock` formula provides one.